A morning briefing, meeting prep, status updates, and follow-ups that carry owners and dates are the outputs promised by one Claude marketplace listing, which says they are stored "all in plain files you own." The raw material is the user's own email, tickets, docs and meeting transcripts. The plugin making this claim in its listing is Unpaid Intern.